The `stats` object of a Claude Managed Agents (beta) session carries an `active_seconds` field of its own. It is a sum of every thread's individual active time, so periods in which threads overlap are not collapsed into one. Despite the shared field name, `stats.active_seconds` is a different measure from `usage.active_seconds`, which counts overlapping activity once and is the duration behind the session's runtime cost.